**I'm building a VM image for Claude Code self-hosted runners under systemd. What belongs in it? And I assume I just SSH in to upgrade Claude Code later?**

Upgrades happen by rebuilding the image, so plan for that instead of patching live VMs. For runners that use the self-hosted Agent Proxy (public beta), the image should contain:

* the `claude` user and `/workspace`
* the runner egress rule, which limits what the runner can reach, with its unit enabled and its kernel settings
* Claude Code
* the Agent Proxy's certificate authorities (CAs)
* the SSH setting that denies the runner's user
* the runner unit itself

Build this image first. The remaining setup, including the runner's secret, happens at each VM's first boot.